The request lifecycle of a chat application built on Claude through Google Cloud's Vertex AI consists of five steps: Request to Server, Request to Vertex, Model Processing, Response to Server, and Response to Client. The user's message travels from the app to the developer's server and then on to Vertex AI, where Claude generates text. The result returns along the same path in reverse. The full cycle completes in seconds. Developers who know these steps can architect better systems and debug issues more effectively.